`MessageParam::Content`, `BetaMessageParam::Content`, and `BetaMessageParam::ClearAt` are removed in v2 of the Claude API Ruby SDK (API version `2026-10-21`), while the `Role` enum modules remain. Replacement names beginning with `Beta` are under `Anthropic::Beta`, and the rest are under `Anthropic`. System messages get a content constant separate from the general one.

```text
MessageParam::Content      -> MessageContentParam
                              (system message: SystemMessageParam::Content)
BetaMessageParam::Content  -> BetaMessageContentParam
                              (system message: BetaSystemMessageParam::Content)
BetaMessageParam::ClearAt  -> BetaSystemMessageParam::ClearAt
```